**Controlling how hard an agent works per inference call in Claude Managed Agents**

Five levels describe how much work Claude puts into each inference call for an agent: `low`, `medium`, `high`, `xhigh` and `max`. Support varies by model, so pairing a model with a level it does not accept fails at agent create time. In the Claude Managed Agents beta the setting is `model.effort`, given either as a plain string or in the form `{"type": "high"}`. With the Anthropic Python SDK (0.118.0 or later):

```python
import anthropic

client = anthropic.Anthropic()
agent = client.beta.agents.create(
    name="standards_researcher",
    model={"id": "claude-sonnet-5-5", "effort": {"type": "high"}},
    betas=["managed-agents-2026-04-01"],
)
```